**Q: After upgrading Anthropic's TypeScript Bedrock package, merely reading `client.userProfiles` on my `AnthropicBedrock` client throws. Is that a bug?**

It is intentional. Version 0.36.0 (2026-10-20) of `@anthropic-ai/bedrock-sdk` made the `AnthropicBedrock` client throw an `AnthropicError` when `userProfiles` or `beta.userProfiles` is read, because `AnthropicBedrock` doesn't serve user profiles. Reading the property is enough to trigger the error, so remove those accesses from code that uses this client.

The same release made a related change to the package's Mantle client, `AnthropicBedrockMantle`. With 0.36.0 it began sending `user_profile_id` in the request body on Messages requests and on token counting requests.